**Q: What is the "who does that go to?" question in the employment-legal setup used for, and where does my answer end up?**

That is the escalation question in the cold-start-interview skill of the employment-legal plugin, from Anthropic's claude-for-legal repository. It asks who signs off when a review finds something needing a more senior person: a termination with discrimination or retaliation risk, an investigation that escalates, a classification call at the edge, an accommodation denial, or a decision above your authority. You give a name, a role such as the GC or head of HR, or "I decide myself."

The answer feeds escalation routing in /termination-review, /worker-classification, /investigation-open and every other skill. It is recorded in the plugin config as `## Practice setting`, or included in the `## Who we are` section.